**Q: To keep things tidy on Claude Sonnet 5.5, I was going to join my app's reminder and the user's mid-task comment into one string. Any problem with that?**

Yes. On Claude Sonnet 5.5 and Claude Haiku 5.5, an application notice and the user's words must never share a block. Each has its own place in the Messages API request. The user's words go in a `text` block after the last `tool_result` in the `user` message. The notice goes in a system message after that `user` message.

```json
[
  {
    "role": "user",
    "content": [
      { "type": "tool_result", "tool_use_id": "toolu_01", "content": "Build succeeded" },
      { "type": "text", "text": "Please bump the version number too." }
    ]
  },
  { "role": "system", "content": "The remaining token budget is now 20,000 tokens." }
]
```

These are the last two entries of `messages`, following the `assistant` turn that made the tool call.